**Preserved-thinking migration: integrations that are exempt**

A preserved-thinking migration is the work of changing a Claude integration so it stops editing conversation content it already sent. On models with preserved thinking, such as Claude Fable 5.2 and Claude Opus 5.5, those edits invalidate later `thinking` blocks. The migration is unnecessary when Claude Code, claude.ai or Claude Managed Agents manages the conversation history. The Claude Agent SDK is exempt under one condition: it manages the history, and the system prompt given to it stays the same.